The `limit` argument of `client.organization.academy.enrollments.list(...)` in Anthropic's Python SDK sets the page size when a Claude Enterprise organization lists Claude Academy enrollments through the Admin API. It does not cap the total number returned. Iterating over the result fetches more pages automatically as needed, so this loop continues past the first 1000 enrollments if there are more:

```python
client = anthropic.Anthropic()

enrollments = client.organization.academy.enrollments.list(
    order_by="updated_at", order="asc", limit=1000
)
for enrollment in enrollments:
    print(enrollment.course_id)
```